**Who decides: Claude or the person**

Asking who makes the decision to use something tells a developer which MCP feature to build. If Claude decides during a task, whether to act or to look something up, it belongs on the MCP server as a tool. If a person chooses to give it to Claude, it is either a resource, meaning data they attach, or a prompt, meaning a saved message they send. This split comes from the MCP specification and describes how Claude Code works, except that in Claude Code Claude is also able to locate and read resources on its own.